Chain-of-thought verification is an advanced technique for dealing with hallucinations, the incorrect or context-inconsistent text that Claude sometimes generates. It relies on Claude's thinking feature with this setting:

```text
display: "summarized"
```

When an answer looks wrong, the developer reviews the summarized reasoning found in the `thinking` blocks. That review can reveal faulty logic or assumptions behind the answer.